`block_binding` is a field inside `thinking` that Claude Sonnet 5.5 accepts only with thinking on; beside `{type: "between_tools"}` it is a 400. It relates to the history-editing check, which binds a thinking block to its conversation and covers Claude Sonnet 5.5 blocks. A request fails the check when the system prompt, tool list or an earlier message changed since the block was produced. With `prefix_mismatch_behavior` unset, that request might or might not get the 400. The field requires beta `thinking-binding-controls-2026-08-01`.

```json
{
  "thinking": {
    "type": "adaptive",
    "block_binding": {"prefix_mismatch_behavior": "drop_block"}
  }
}
```